**Q: I'm drafting my first protocol with Anthropic's clinical-trial-protocol skill, and the NIH/FDA template has a Statement of Compliance up front. What is it supposed to say, and do I write it from scratch?**

The statement declares that the trial will be conducted in compliance with three things: the protocol itself, International Conference on Harmonisation Good Clinical Practice (ICH GCP), and applicable state, local and federal regulatory requirements. There is no need to start from a blank page, because the template supplies two example statements and instructs the author to select one of them. The first lists specific parts of the US Code of Federal Regulations, while the second refers to the funding NIH Institute or Center's Terms and Conditions of Award. The statement comes before Section 1, Protocol Summary.